**Two documents, two directions: the tracker and the log**

A career plan has to answer two questions: what to do next, and what has already been accomplished. In the Claude Academy career planning use case, Claude answers each with its own file, and both come from one prompt.

The Career Action Tracker, a DOCX file, faces forward and is formatted for weekly review. It can open with a side-by-side gap analysis of the target roles and continue with skill-building projects that carry timelines, milestones laid out semester by semester, a networking strategy, a learning roadmap and local resources. For a student at UC Berkeley, the local resources were campus offerings and Bay Area networking events.

The Skills Portfolio Log, an XLSX workbook for Excel, faces backward and serves as an evidence bank. Its tabs can include:

- a project log with metrics
- a skills inventory with proficiency levels and proof points
- quantified achievements
- STAR stories, which are behavioral interview stories mapped to competencies such as leadership or collaboration
- a learning log of courses, books and workshops

The log is useful at application time, when resume bullets and cover letters need concrete material. Claude can also work from it directly. A request such as "Using my portfolio log, show me how to adapt my resume for PM, design, and research roles" leads Claude to explain what to emphasize for product management, for design and for research, drawing on the same record of completed work for all three.